**Last time a session with hundreds of images hit "Request rejected as unprocessable by the model," it failed on every single turn. Is that still how Claude Code behaves?**

It depends on your version. Before v2.1.290, a Claude Code session holding hundreds of images could fail with that API error turn after turn. Starting with v2.1.290, Claude Code can strip older images and documents out of the refused request and send it again.

If the error still keeps showing up in a conversation with images or documents, remove them by hand: press Esc twice to go back past the turns that added them, or run `/clear` to start over.